**Onboarding conversation: a new engineer asks about the Claude Files API on Microsoft Foundry**

**New engineer:** Our service runs on Microsoft Foundry (hosted on Anthropic), and it resends the same style guide with every request. Is there a better way?

**Mentor:** Upload it once with the Files API. You get back a `file_id`, and each Messages API request refers to that ID in a `document` block. `image` and `container_upload` blocks accept a `file_id` too.

**New engineer:** Is that technique specific to Foundry?

**Mentor:** No. Citing a `file_id` in a Messages request is available everywhere the Files API is: Foundry, the Claude API, Claude Platform on AWS, and Claude Models on Google Cloud (Anthropic managed).

**New engineer:** I also read about mounting uploads in the sandbox of a Managed Agents session. Could we try that here?

**Mentor:** That is where Foundry stands apart. For the Files API, Foundry lists just the Messages API, as Available on all models, and has no Managed Agents entry. The other three platforms list both APIs.

**New engineer:** Are there cases where I should steer someone away from the Files API altogether?

**Mentor:** Ask first how the data has to be handled. If an application's data must fall under zero data retention, or under HIPAA, the US health privacy law, the Files API cannot be counted on for that, because `/v1/files` is not eligible for either. Our style guide has no such requirement.

**New engineer:** Anything else to watch?

**Mentor:** Uploaded files are accessible to the entire workspace, not only to the user or conversation that produced them. Files that must stay separate belong in their own workspace, accessed only with keys scoped to it.